# Case Study: Building an Archive Assistant on Claude Sonnet 5

A local history society wanted to ask questions about its newsletter archive: 620,000 words of typed text plus a set of photographed pages. A volunteer developer chose Claude Sonnet 5 and met three practical questions.

**Can the typed archive go into one request?** The volunteer remembered that a million tokens held about 750k words and expected room to spare. That ratio applies to models older than the current tokenizer, the scheme for splitting text into tokens that was introduced with Claude Opus 4.7. On the current tokenizer, the 1M tokens of the Claude Sonnet 5 context window equal roughly 555k words, or about 2.5M Unicode characters. By that estimate 620,000 words is too much, so the archive was divided by decade.

**What about the photographs?** Claude Sonnet 5 accepts images as input alongside text, so the photographed pages could be sent with a question. Answers come back as text, which suited a question-and-answer tool.

**Will the model know about recent events?** January 2026 is the training data cutoff for Claude Sonnet 5, and it is also the reliable knowledge cutoff, the point through which the model's knowledge is most extensive and reliable. Members asking about the society's spring 2026 meetings get answers from newsletters placed in the request.

The volunteer made one more choice to ease upkeep. Instead of typing the model's limits into the script that splits the archive, she had the script look them up, because the Models API reports limits and capabilities for Claude Sonnet 5 programmatically.